Grace runs monthly donor reports for a wildlife charity. Her Python script asks Claude to write fresh spreadsheet-generating code each time, and the results differ from run to run.

Claude Skills suit her case because a Skill bundles instructions with helper scripts that are known to work. The Claude Cookbook Skills tutorial of October 14, 2025 says Claude then relies on proven code patterns and does not have to generate everything from scratch, which improves reliability, saves time and yields more consistent, professional results. Its example pairs `claude-sonnet-4-6` with the Anthropic-managed `xlsx` Skill through the Anthropic Python SDK's beta API:

```python
response = client.beta.messages.create(
    model="claude-sonnet-4-6",
    max_tokens=4096,
    container={"skills": [{"type": "anthropic", "skill_id": "xlsx", "version": "latest"}]},
    tools=[{"type": "code_execution_20250825", "name": "code_execution"}],
    messages=[{"role": "user", "content": "Create a monthly donations Excel report"}],
    betas=["code-execution-2025-08-25", "files-api-2025-04-14", "skills-2025-10-02"],
)
```

Grace must include the code execution tool, as shown.